**I'm new to this. Our Claude API organization has lots of workspaces, and I only want telemetry from some of them. Is it all or nothing?**

You can choose. The required `workspaces` parameter of `POST /v1/organizations/telemetry_destinations` decides which of the organization's workspaces an OpenTelemetry destination covers, and it has three types:

- `type: "all"` covers every workspace of the organization and doesn't take `workspace_ids`.
- `type: "include"` covers only the workspaces on the destination's list.
- `type: "exclude"` covers every workspace except the ones on the list.

To pick a few workspaces, use `include` and list their IDs:

```json
{
  "endpoint_url": "https://gateway.example.com",
  "workspaces": {
    "type": "include",
    "workspace_ids": ["wrkspc_..."]
  }
}
```

If it's shorter to name the workspaces you want left out, use `exclude` with those IDs.